**Claude Opus 4.6 has fast mode, doesn't it? My calls go through without errors, but output isn't any quicker.**

Claude Opus 4.6 doesn't support fast mode, and a successful response doesn't mean it ran fast. When a request to Claude Opus 4.6 carries `speed: "fast"` along with the `fast-mode-2026-02-01` beta header, it succeeds rather than erroring, but it runs at standard speed. Look at `usage.speed` in the response, which will read `"standard"`.

The platform matters here. On Claude Models on Google Cloud (Anthropic managed), the same request returns a `400` error even with the header. For faster output on the Claude API, switch to a model that has fast mode, such as Claude Opus 5.5 (`claude-opus-5-5`).